For `transcript_read_server_busy`, a 429 from the Compliance API endpoint `GET /v1/compliance/apps/sessions/local/{session_id}/messages`, the fix has four parts:

1. Wait the number of seconds in `retry-after`. If the header is absent, back off exponentially from 1 second, doubling up to 60 seconds.
2. Send the same request unchanged, with the same `page` value, or none if it had none.
3. If the error returns, wait and retry the same way.
4. If it keeps recurring across runs, contact your Anthropic representative and include the `request-id` response header.